Release day leaves an open-source maintainer with a conflicted branch, uncommitted work, no release notes, and a staging deploy he still does by hand. Claude Code handles each of these git and release tasks from a plain prompt.

Merge conflicts, with an explanation of the choices:

```text
resolve the merge conflicts in this branch and explain what you kept from each side
```

A commit with a generated message:

```text
commit these changes with a message that summarizes what I did
```

Release notes drafted from git history between two versions:

```text
compare v2.3.0 to v2.4.0 and draft release notes grouped by feature, fix, and breaking change
```

A CI workflow to replace the manual deploy:

```text
write a GitHub Actions workflow that runs the tests and deploys to staging on every push to main
```

He replaces the version numbers and branch name with his own before sending.